**Which Claude Code commands stop working when feature flags aren't fetched?**

Feature flags are switches Claude Code fetches from Anthropic to enable some features. When a session skips that fetch, for example because of `CLAUDE_CODE_DISABLE_FEATURE_FLAGS`, the commands you lose include:

- `claude import` and `/import`
- `/skill-doctor`, plus its report in the **Stats** tab of `/plugin`
- `/big-bets`, `/claude-approvals`, `/eval-builder` and `/access`
- `/project` and `/tags`
- ultrareview
- `/notifications`, along with turning on previews through `showNotificationPreviews`
- `/restart` on Pro, Max, and Ultra plans

`/ship` and `/steward` are unavailable as well, with one exception: they run with Claude Code v2.1.331 or later on a third-party provider or in a Claude apps gateway session.